In the editor plugin that Ingrid develops for a technical-writing team, users keep asking for a way to jump from an agent's note to the conversation it came from. She had planned to search open sessions by display name.

The TypeScript Agent SDK provides `fromSession` on a `peer` origin, the provenance attached to a message from another Claude Code agent. It is the sender's host-openable session ID, set by the sender's host precisely so a UI can link back to the sending session. It requires Claude Code v2.1.216 or later and is optional in the type.

```typescript
function linkTarget(origin: SDKMessageOrigin) {
  return origin.kind === "peer" ? origin.fromSession : undefined;
}
```

Like `from`, the value is sender-asserted. Ingrid can use it as the destination of an "open sender" link, but her plugin must not treat it as proof of who sent the message.